**Handover memo: the follow-up edits feature of our Go presentation service**

You are taking over the code that lets users revise a deck that Claude built with the `pptx` Agent Skill. It uses the Anthropic Go SDK and the model `claude-opus-5-6`. Here is what you need before changing it.

All of it runs on `client.Messages.New` with `anthropic.MessageNewParams`. Neither variant of the `Container` field, `OfContainers` or `OfString`, is beta, so skills and container reuse need nothing from the beta namespace.

The opening request puts only `Skills` in `anthropic.ContainerParams` and leaves `ID` unset. An edit request repeats the `skills` slice and the `CodeExecutionTool20260521Param` tool, appends the previous reply and the user's new instruction to `Messages`, and attaches the container id:

```go
next := anthropic.MessageNewParams{
    Model:     "claude-opus-5-6",
    MaxTokens: 16000,
    Container: anthropic.MessageCreateParamsContainerUnion{
        OfContainers: &anthropic.ContainerParams{Skills: skills},
    },
    Tools: []anthropic.ToolUnionParam{
        {OfCodeExecutionTool20260521: &anthropic.CodeExecutionTool20260521Param{}},
    },
    Messages: []anthropic.MessageParam{
        anthropic.NewUserMessage(anthropic.NewTextBlock("Create a 3-slide onboarding deck")),
        response.ToParam(),
        anthropic.NewUserMessage(anthropic.NewTextBlock("Add a slide listing key contacts")),
    },
}
if response.Container.ID != "" {
    next.Container.OfContainers.ID = anthropic.String(response.Container.ID)
}
```

Please keep the `if`. `response.Container.ID` is a plain string, and it is `""` whenever the response has no container. Only a non-empty value is wrapped in `anthropic.String` and assigned.

You will not find a separate download path for decks, because a skill's output is an ordinary code execution file. The service collects each `FileID` from the code execution result blocks in the response and hands it to `client.Files.Download`.